**What can I actually do with spend limit increase requests through the Claude API?**

You can do four things. The Claude API's beta organization Spend Limit Increase Requests resource has endpoints to list, get, approve and deny requests, all under `/v1/organizations/spend_limit_increase_requests`. The two read operations use `GET` and the two decisions use `POST`:

```
GET  /v1/organizations/spend_limit_increase_requests
GET  /v1/organizations/spend_limit_increase_requests/{spend_limit_increase_request_id}
POST /v1/organizations/spend_limit_increase_requests/{spend_limit_increase_request_id}/approve
POST /v1/organizations/spend_limit_increase_requests/{spend_limit_increase_request_id}/deny
```

Listing returns an organization's requests with the most recent first, and getting retrieves one request by its ID. Approve and deny each act on a request that is still pending.